**Which `injection_location` values get rejected?**

*Adding client-side validation before I call the Claude Managed Agents vault API. What should I block for environment-variable credentials?*

Two categories return 400, on create and on update alike.

The first is any request that would leave both `header` and `body` disabled, since the secret needs at least one part of the request to be substituted into. `{"header": false, "body": false}` is the obvious case. Updates merge field by field, so `{"header": false}` sent to a header-only credential also disables both.

The second is an explicit `null`, whether for the whole `injection_location` object or for either field, as in `{"header": true, "body": null}`. Drop the key from the JSON instead. On create, omitting the whole object enables both locations, while omitting one field of a provided object makes it `false`.